# Decision guide: where to invest when agents enter a code base

Asked in an "Office Hours with Boris Cherny" episode what he would tell CTOs and other engineering leaders, Spotify's Chief Architect and VP of Engineering, Niklas Gustavsson, advised them not to ignore foundational capabilities: test automation, verification and standardization. The situations below match common problems to what he and Cherny, creator of Claude Code at Anthropic, said.

**If the same thing is written many ways across repositories,** look at standardization. Spotify had driven more consistent code bases and more alignment on tools and frameworks, originally to make humans more productive, and the work transferred well to agents. Gustavsson explained that Claude draws inspiration from other code in the repos, and "if they look ten different ways, Claude is going to be more confused." He spoke of Claude generally, without a model version.

**If quality practices live in people's heads,** encode them. Cherny considered the quality-versus-speed trade-off a false dichotomy: speed comes from automating those practices into a skill, a CLAUDE.md or a set of instructions that Claude can carry out.

**If speed is rising,** keep funding quality. Gustavsson said Spotify was holding its quality metrics neutral while getting significantly faster, at the cost of investment in test automation and continued investment in reliability practices. He saw a real risk of slipping on quality without very active investment.

**If existing practices seem obsolete,** Gustavsson's advice was to keep them, though they might look different. "There's a new actor in your code base, but the fundamentals seem to apply equally well," he said, adding that this had at least been the case in Spotify's environment.